**Q: How do I stop one subagent without halting the rest?**

Include the thread's ID in the interrupt. Each agent in a Claude Managed Agents multiagent session (beta) runs in its own thread, and a `user.interrupt` event carrying `session_thread_id` targets that one thread. With the Python SDK:

```python
client.beta.sessions.events.send(
    session.id,
    events=[{"type": "user.interrupt", "session_thread_id": thread_id}],
)
```

Here `thread_id` holds the ID of the subagent thread you want to stop. Leaving the field out changes the scope completely: the interrupt then reaches every non-archived thread in the session, the primary thread included. Naming a thread that has already terminated returns a 400 error.